A team building a sales-research agent connected a secret manager to its agent server last week. A developer expected the service credentials saved months ago to have moved over, and is puzzled that only recent ones show up in the secret manager.

This is how self-hosted Claude Managed Agents behaves. In this setup you run the server and its database. A vault credential is a credential that the server keeps, such as an `mcp_oauth` credential. When you configure a secret manager, the server keeps the secret of each new vault credential there instead of in the database. The change applies from that point on: secrets that the server stored earlier stay in the database.

The team's secrets are therefore in two places. Those from credentials created after the change are in the secret manager, and the older ones are still in the database.